**Ten seconds between attempts to deliver a Managed Agents event**

Tool results and approvals still need to reach a Claude Managed Agents (beta) session after a temporary failure, so Anthropic's Python reference tool loop (`anthropic` 2.19.0 or later, Python 3.11 or later) keeps trying. After status 408, 409, 429 or any 5xx, its `send` helper waits and calls `sessions.events.send` again. An error with no status gets the same handling, because `getattr(error, "status_code", None) or 500` substitutes 500. Beneath that helper sits the SDK client's own retrying, configured as `AsyncAnthropic(max_retries=10)`.

```python
print(f"Send failed, retrying in 10 seconds: {error}")
await asyncio.sleep(10)
```